**Old function results piling up**

Kwame builds an agent that checks warehouse inventory. Every lookup returns a long result, and after dozens of requests the history is mostly stale stock tables. He has been writing his own code to strip them.

The Claude API's beta `context_management` parameter is meant for this kind of control. It governs how Claude manages context across multiple requests, such as whether to clear function results or not. It is an optional body parameter that takes a `BetaContextManagementConfig` value or null, and the beta `POST /v1/messages/count_tokens` endpoint accepts it as well.

Kwame has one constraint to plan around. `context_management` cannot be combined with `compaction`, the parameter that makes `POST /v1/messages` summarize the conversation into a `compaction` block. A single request can set one or the other, never both.